**Q: Hi! First time building a Zoom Video SDK app on Linux, and I've just learned that I have to draw the video myself. There seem to be several libraries for this. Which one should I pick?**

It depends on the kind of app. The SDK hands you raw YUV420 frames, which most UIs need converted to RGB, and the Zoom plugin's Linux guide (in Anthropic's knowledge-work-plugins repository) makes three recommendations:

- For a simple app, use libyuv, a library that does the YUV-to-RGB conversion.
- For a cross-platform app, use Qt together with libyuv, so that libyuv converts each frame and a Qt widget paints it.
- For a performance-critical app, use SDL2 or OpenGL.

If you land in the third group, note that the guide rates an SDL2 YUV texture as very fast and simple, and an OpenGL shader as fastest but complex.